The back end of a math-tutoring site is written in Rust. It has started a Claude Managed Agents session and wants to hand the agent a teacher's request for a small example program. With the Rust SDK's beta Managed Agents methods, that request goes to the session as an event. `BetaManagedAgentsEventParams::user_message("...")` builds the user message, and `events.send(...)` delivers it inside an `EventSendParams` that names the session. The event stream should already be open, because it delivers only later events.

```rust
use anthropic::types::beta::sessions::events::{
    BetaManagedAgentsEventParams as UserEvent, EventSendParams,
};

let events = client.beta().sessions().events();
let mut stream = events.stream(&session.id).await?;
let event = UserEvent::user_message("Write a script that prints the first 20 primes");
events
    .send(EventSendParams::builder().session_id(&session.id).events([event]).build())
    .await?;
```

The same `send` call carries tool confirmations and custom tool results, so a small closure that takes a `UserEvent` can serve all three kinds.